**I feel a bit silly admitting this, but I've asked an AI about a health symptom, and last week I had it look over an email I was scared to send. I assume hardly anyone does that. Does Anthropic have anything that speaks to it?**

Other people do this too, and Claude Academy has a tutorial built around it. "What does AI know about me?" opens with the observation that people sometimes ask AI things they wouldn't broadcast. Its examples are medical questions, money worries, and emails that people are nervous to send, so two of the three match what you described. From that starting point, the 5-minute video asks what an AI actually knows after you hand it such details.